A reviewer used to strict style rules spots two things in a pull request for Anthropic's PHP library: a small helper class tucked into another class's file, and a statement that exists only to satisfy the static analyser. She is about to comment on both.

REVIEW.md in anthropics/anthropic-sdk-php says to leave them alone, under conditions. An `@internal` helper class declared in the file of its only user is not reported, unless it names a class from an optional package. An `assert()` is not reported when its only job is to narrow a type for PHPStan, on a value that the code already guarantees. So she checks that the helper is marked `@internal`, has no other user and names no optional-package class, and that the asserted value is already guaranteed. If all of that holds, she drops both comments.